# How to write an incident block in an `oncall-handoff` report

These steps follow the report template of the `oncall-handoff` skill in Anthropic's claude-tag-oncall plugin.

**1. Check that it qualifies.** An event enters the Incidents section only through a high-urgency page or a formal declaration. Nothing else counts.

**2. Order the blocks.** Each incident gets one block, and the newest goes first.

**3. Write the heading.** It carries the date, a short title, the severity, the time from start to mitigation with its timezone, and links:

```
**<date> <short title>** (<SEV>, <start>–<mitigated> <tz>) — <thread link> ·
<incident channel link, if one exists>
```

**4. Fill in four lines.**

- *What happened:* one sentence in plain words on what the service does and what actually happened, placed before any metric or monitor name.
- *Impact:* a number and its unit over a window, the percentage of what that represents, and who noticed first.
- *Cause and fix:* the confirmed cause with an evidence link, then what changed with its link. Say so if the fix is temporary. With no confirmed cause, write "undiagnosed, contained by `<action>`".
- *Watch for:* the metric or query that would show the problem returning, with its link.

**5. Stop at four.** The template's rule is that an incident needing a fifth line deserves a postmortem, not a longer block.

**6. Add a diagram only when it applies.** If the explanation involves more than two systems, Claude is told to post a simple mechanism flow diagram made of boxes and arrows. It shows what broke, what that hit, what the user saw, and what recovered it. The diagram goes out as its own message with a one-line caption.